**A conversation about an hourly report script**

Two engineers are looking at a cron job that uses Claude Managed Agents, where an agent is a stored configuration and a session is one interaction with it.

**Priya:** The job works. It calls `agents.create()`, opens a session and finishes. Why change it?

**Tomas:** Because it runs every hour, and every hour it makes another agent. Creating an agent per cron tick is wrong, and so is creating one per request.

**Priya:** What does it actually cost us?

**Tomas:** Three things. Last hour's agent is never used again, so orphaned objects accumulate. Each run pays the latency of the create call. And versioning stops meaning anything, since we have a pile of separate agents instead of one agent with versions.

**Priya:** So where does the call go?

**Tomas:** Into setup that runs once. We save the `agent_id` in config, an env variable or the database. The hourly code then calls only `sessions.create(agent={type:..., id: ID})` with that saved ID.

**Priya:** I could write a small setup script with the SDK.

**Tomas:** You could, but who edits this agent's prompt?

**Priya:** I do, by hand.

**Tomas:** Then define it as a file under version control and sync it with `ant apply`, a command in the `ant` CLI. That is the recommended route for agents and environments that a human maintains. `agents.create()` does the equivalent job in code, and I would save it for cases where provisioning has to be programmatic.